The stopped-answering procedure of the Compliance API's daily Security posture check applies to an organization whose endpoint calls returned a 200 in the past and now return a 404 on several consecutive runs. Bring in a person, and do so only once. Regardless of why the 404s began, resolve that organization's unresolved mismatches and its placeholders (stand-in records for what your stored Activity Feed activities or the endpoint response lack) without sending them for review. The organization stays on your call list, and a later 200 means you reopen everything you resolved.